One shared C# request builder serves every AI feature of an online-course marketplace, and each feature picks its own Claude model. The platform engineer wants a single rule for when the builder should ask that declined requests be passed on automatically.

The fitting feature is the `"default"` server-side refusal fallback, which is in beta. The builder should add it to the beta messages call for these models: `claude-fable-5-2`, `claude-fable-5-1`, `claude-opus-5-6`, `claude-opus-5-5`, `claude-opus-5`, `claude-sonnet-5-6` and `claude-sonnet-5-5`.

```csharp
Fallbacks = new Default(),
Betas = ["server-side-fallback-2026-07-01"],
```

A decline in a category with a recommended fallback is then re-served by that model in the same call, while other refusals stand. The rule also needs a platform check, since this parameter is documented only for the Claude API and Claude Models on Google Cloud (Anthropic managed).